**How does a hand-built worker get permission to poll for work on Google Cloud?**

It signs in with Google Cloud credentials, and those must sit out of reach of the tool calls that the worker runs for the agent. This applies to self-hosted sandboxes in Claude Managed Agents (beta) on Claude Models on Google Cloud (Anthropic managed), where you write the worker yourself. For authorization, a single project-level grant to the worker's Google Cloud identity supplies every permission a worker requires. The role to grant is `roles/claude.user`.